**Do both service principal statements in the sample CMEK key policy for Claude Platform on AWS use the same conditions? I was going to copy one block twice.**

They differ. In the sample AWS KMS policy for customer-managed encryption keys (CMEK), the statement allowing `kms:Encrypt`, `kms:Decrypt`, and `kms:GenerateDataKey` has two conditions:

```json
"Condition": {
  "StringEquals": {
    "kms:EncryptionContext:anthropic:compartment_uuid": ["<COMPARTMENT_UUID>"]
  },
  "ArnLike": {
    "aws:SourceArn": "arn:aws:aws-external-anthropic:*:<AWS_ACCOUNT_ID>:workspace/*"
  }
}
```

The `kms:DescribeKey` statement has only one:

```json
"Condition": {
  "ArnLike": {
    "aws:SourceArn": "arn:aws:aws-external-anthropic:*:<AWS_ACCOUNT_ID>:workspace/*"
  }
}
```

Substitute the workspace's compartment ID for `<COMPARTMENT_UUID>`, and the ID of the AWS account hosting your organization for `<AWS_ACCOUNT_ID>`. The `ArnLike` entry is identical in both statements, while `StringEquals` appears only in the encrypt/decrypt one.